**Q: Our nightly batch script and our chat app share a Claude model in Microsoft Foundry. How do I manage their rate limits apart, and how does a request pick a side?**

Deploy the same model more than once, giving each deployment a different name. Microsoft Foundry lets you do this to manage separate configurations or rate limits. A request chooses its deployment through the `model` parameter, which takes the deployment name. In Python, with `client` being an `AnthropicFoundry` instance from the Anthropic SDK:

```python
message = client.messages.create(
    model="my-claude-deployment",
    max_tokens=1024,
    messages=[{"role": "user", "content": "Hello!"}],
)
```

The other workload passes its own deployment's name there. Settle on names up front, because a deployment name can't be changed after creation.